`connection_type`, `connection_auth_target` and `user_profile_id` are authorization request parameters that signing in with Claude (beta) does not use. An app should leave all three out of a sign-in request. That applies whether the app sends its parameters in the query string of a standard authorization request or in the body of a pushed authorization request.